**Turning a rules handout into an automatic sorter**

Devon volunteers as the only developer for a neighborhood tool-lending club. The club has a one-page handout on what members may post to the message board, and Devon wants software to apply it.

The Claude Cookbook recipe "Building a moderation filter with Claude" (published March 3, 2024) gives a basic approach for the Claude API that starts from written rules like these:

1. Write a prompt that describes the categories to filter for, such as "ALLOW" and "BLOCK".
2. Under each category, add detailed descriptions or examples of the content that falls into it.
3. Insert the user-generated text, here a member's post, into the same prompt.
4. Ask Claude to categorize that text according to the guidelines provided.

Devon rewrites the handout as two lists, one per category, and adds the post below them. The recipe's Python example sends such prompts to `claude-haiku-5-5`.